A shopper in Montevideo wants a new pair of running shoes, but she does most of her buying by chatting with sellers on her phone and has no wish to open yet another store app. Zapia was made for people like her. It is an AI assistant launched by BrainLogic, a startup that builds GenAI-first products, meaning products built around generative AI, for Latin Americans. Zapia works through messaging apps such as WhatsApp, where it holds natural, localized conversations with Latin American consumers. In those conversations it helps them discover products, get recommendations, make purchases and receive support. The experience is tailored to the user's specific country and region. Anthropic's customer case study describes Zapia as running on Claude through Google Cloud.